**Q: My agent overwrote a memory with junk. Since Claude Managed Agents versions memories, I assume there's a restore endpoint I can call?**

There isn't one. To roll back, retrieve the earlier version and write its old `content` again.

Every write to a Claude Managed Agents memory store creates an immutable memory version with an ID prefixed `memver_…`. These versions can be listed, retrieved or redacted. They are retained for 30 days, and recent versions are always kept.

For writers that might collide, optimistic concurrency is available: supply a `content_sha256` precondition with the write.